**"Predefined" and "inline": the two agent categories**

"Predefined" and "inline" label the two categories of helper agent in Claude Managed Agents multiagent orchestration (beta). Each subagent, meaning an agent that receives a delegated task, belongs to one of them, and so does each agent in a workflow run, the background program that runs many agents. A predefined agent was created earlier and is listed in the `multiagent` block, while an inline agent is unsaved. Either category works under `subagents` and under `workflows`. These settings belong to the `multiagent_20261001` type, which Amazon Bedrock does not offer.